Someone new to Claude Code often wants to see what Claude will do before any file changes, especially the first time a task spans several files. Reading Claude's intended steps in advance is the quickest way to work out how far to trust it, which is why Anthropic's Claude Code communications kit gives pilot users this advice for their first multi-file change. The setting that produces the preview is plan mode: keep pressing Shift+Tab until "plan" is shown.